The same sign-out can look different to two integrations reading `GET /v1/compliance/activities`. One receives `user_logged_out` with `organization_id` set to `null`, which is the activity belonging to the member's account. The other receives a copy with its own `id` and a linked organization in `organization_id`. The difference comes from the credential: the first integration holds a parent organization key, which never gets copies, and the second holds a key for one linked organization, which gets copies in place of account-level entries from the Compliance API Activity Feed.